The teaser skill in the Investment Banking plugin of Anthropic's anthropics/financial-services repository calls for 4-6 bullet points under Investment Highlights in an anonymous sell-side teaser. The topics it lists are market leadership or positioning, revenue quality, growth profile and trajectory, margin profile and expansion opportunity, management team strength, and strategic value or synergy potential. Revenue quality covers the recurring percentage, retention and diversification.